**The `users` and `searches` tables in Zoom's unsplash-chatbot**

The database schema of unsplash-chatbot, Zoom's image search sample for Team Chat, consists of two tables. `users` holds an integer primary key, a unique `zoom_user_id` and a text `preferences` column. `searches` holds an integer primary key, a `user_id` foreign key to `users(id)`, the `query` text and a `timestamp` that defaults to the current time. The Zoom plugin's Team Chat samples reference shows it as follows:

```sql
CREATE TABLE users (
  id INTEGER PRIMARY KEY,
  zoom_user_id TEXT UNIQUE,
  preferences TEXT
);

CREATE TABLE searches (
  id INTEGER PRIMARY KEY,
  user_id INTEGER,
  query TEXT,
  timestamp DATETIME DEFAULT CURRENT_TIMESTAMP,
  FOREIGN KEY (user_id) REFERENCES users(id)
);
```